**Q: I've used the Claude API for a long time and remember system text only going in the top-level `system` parameter. Can I put a system instruction partway through the conversation now, and which beta flag turns that on?**

You can, on models that support it, and no beta header is involved. The Claude API allows entries with `role: "system"` in the middle of the `messages` list, so an instruction can sit among the user and assistant turns at the point where it becomes relevant.

Two conditions matter. The feature works only on supporting models, so confirm support for the model you call. The first message in `messages` must also still have the role `user`, which means a system-role entry can't open the list. The top-level `system` parameter remains available, for example in the Python SDK's `client.messages.create(...)`.